`timeouts.upstream_ttfb_ms` bounds how long a request can wait for a free slot when a Claude apps gateway replica is at its concurrent upstream request limit (256 by default) and the upstream is `provider: anthropic`. A request arriving at a full replica waits inside the gateway, and the developer sees a response that is slow to start or appears to hang. Once the wait passes `timeouts.upstream_ttfb_ms`, the request gives up on that upstream. It fails with a 502 when no later upstream serves it.